Finding out who let a plugin version bypass its security scan verdict depends on which `claude_plugin_security_scan_override_updated` event you hold from Claude's `GET /v1/compliance/activities` feed. For an event that grants the allowance, the responsible administrator is the `actor`, and the separate user field stays null. For an event that revokes it, the original granting administrator is named in that field, `allowed_by_user_id`. The time of the grant is reported on both kinds of event, even the revocation, in the date-time field `allowed_at`.